**Three kinds of numbers in the Portfolio Review**

Section 4 of the `/pre-meeting` template in Anthropic's Claude for Financial Advisors plugin is the Portfolio Review. It holds reported results, portfolio analytics and optional further reads, and each enters the document on different terms.

| | Reported results | Portfolio analytics | Further reads |
|---|---|---|---|
| Contents | Performance, top contributors and detractors, holdings by account, allocation versus target with drift, cash and flows, unrealized and realized gains | Volatility and risk drivers; stress test impact; allocation versus the closest model | Thematic or factor exposure; concentration and flagged issues; peer or model comparison; wealth projection |
| When it appears | Standard part of the section | Each line is dropped independently when its read is unavailable | Added by revision, only if the advisor asks |

Reported performance compares the household with a blended benchmark over QTD (quarter to date), YTD (year to date), 1-year, 3-year and since inception. The table is labeled net of fees or gross of fees, following how the platform reports it.

The analytics lines carry qualifiers. Volatility is placed within or outside the reference named in the document's Data Note. Stress tests run worst first and are presented as hypothetical shocks on current holdings, not a forecast. The closest model is the platform's nearest match, not a judgment that the household's split is right.

Among the further reads, the wealth projection gives the platform's percentile bands, nominal and real. It is a hypothetical range simulated from forward assumptions and is neither a forecast nor a plan result.

The Data Note supports these numbers. It names the analytics subject, either a saved portfolio with its date or "built from today's holdings". It adds a fee-basis line only when an included read carries the analytics platform's own advisory-fee assumption, stating how that assumption differs from reported performance.